A count of 300+ premium news sources, Benzinga and MT Newswires among them, is part of a body of licensed and cited content that reaches across 25+ years. These numbers come from the Claude marketplace listing for Bigdata.com, which presents that content as the grounding for the financial research it supports in Claude.